**My dashboard lumps Compliance API sign-ins together, but SSO ones seem to follow different rules from magic links. Am I imagining that?**

You're seeing a real split in the Activity Feed. Email-link sign-ins (`magic_link_login_succeeded`) and social sign-ins (`social_login_succeeded`) belong to the member's account, as do sign-outs (`user_logged_out`) and account deletion (`account_deleted`). Account-level activities have a `null` `organization_id`, and the feed records them only for members whose email domain your parent organization has verified. SSO sign-in types, the ones matching `sso_login_*`, are not part of that account-level group. Group your dashboard with that distinction in mind: a member on an unverified domain produces no new magic-link, social sign-in, sign-out, or account-deletion entry at the account level.